**Q: My Celigo flow is stuck. Will the troubleshooting command in the Celigo plugin for Claude start changing things as soon as I run it?**

Not according to its description. The Claude marketplace listing for the Celigo plugin says of the `/celigo-troubleshoot` slash command, "Read-only until I ask for the fix," where "I" is the user. The command diagnoses a Celigo flow that is failing, partial, empty, or stuck. To do so it reads the flow's runs, errors, and execution logs, finds the root cause, and says what to fix.